**Error limits and deduplication**

An automated debugging workflow with Claude, such as a daily GitHub Action that reads CloudWatch logs, needs two controls on the volume of errors it handles. Set a reasonable limit on the number of errors processed so that the logs stay within the context window, the amount of text Claude can work with at once. Also include logic that deduplicates similar errors.